**Hash tags for `RedisSessionStore` on Redis Cluster**

Hash tags, written as `{...}` in a Redis key, are what to add when the TypeScript Claude Agent SDK's reference Redis `SessionStore` adapter runs on Redis Cluster. The adapter stores session transcripts under keys that contain `{projectKey}:{sessionId}`, and keys with that same prefix should hash to the same slot. Wrapping it in a hash tag achieves this. The advice applies only if you use Cluster.